After seeing that `python3.12` worked, the developer of a marathon-training tracker assumed every language followed the same pattern. His instructions told the agent to append version numbers to the JavaScript and Ruby commands too, and those steps went nowhere.

Cloud sandboxes in Claude Managed Agents (beta) handle non-default versions differently per language. Each Python version has its own command. Node.js and Ruby are changed by sourcing a script, which switches the current shell:

```bash
python3.12          # runs Python 3.12 by its own command
source use-node-24  # switches this shell to Node.js 24
```

For Ruby 3.1 or 3.2, the agent sources that version's `use-ruby-*` script, which is on `PATH`. Because the switch applies to the current shell, the agent should run its `node` or `ruby` commands in the shell where it sourced the script. Without a switch, they run Node.js 22 and Ruby 3.3.